A boutique owner types one line to Claude asking for a creator-style clip of her new jacket. She hasn't said whether anyone should talk in it.

The `quickdesign` skill, which teaches Claude to generate media through the `quickdesign` CLI, notes that "UGC video" is ambiguous. It can mean a spoken creator clip, driven by a script, with voice and lip-sync. It can also mean a motion-only beat, such as an OOTD (outfit of the day) reveal, b-roll, or animated stills with text overlays added in post. The skill regards both as legitimate creative formats.

Claude is therefore told to surface the speech-or-silent choice rather than pick one silently. For an ambiguous request like hers, it calls the `AskUserQuestion` tool with two options: spoken, with a draft 4-8 word hook, or silent with post-overlay text.